**The `com.anthropic.models.beta.vaults.credentials` package**

`com.anthropic.models.beta.vaults.credentials` is the Anthropic Java SDK package for credentials stored in Claude Managed Agents vaults, which hold authentication for MCP servers. It contains the beta params classes for creating and updating a credential, along with the MCP OAuth create, refresh, update and refresh-update classes.

```java
import com.anthropic.models.beta.vaults.credentials.CredentialCreateParams;
import com.anthropic.models.beta.vaults.credentials.CredentialUpdateParams;
import com.anthropic.models.beta.vaults.credentials.BetaManagedAgentsMcpOAuthCreateParams;
import com.anthropic.models.beta.vaults.credentials.BetaManagedAgentsMcpOAuthRefreshParams;
import com.anthropic.models.beta.vaults.credentials.BetaManagedAgentsMcpOAuthUpdateParams;
import com.anthropic.models.beta.vaults.credentials.BetaManagedAgentsMcpOAuthRefreshUpdateParams;
```